Where do a subagent's edits go when a Claude Code background session spawns it? They follow the parent, because the subagent takes over the session's working directory. After the session has entered its git worktree, the subagent writes there too, leaving your working copy alone. If the subagent should have a worktree apart from the session's, there are two ways to ask: pass `isolation: "worktree"` at spawn time, or put this line in the subagent's frontmatter:

```yaml
isolation: worktree
```